Ingrid manages a small design agency where every software purchase goes through her. She would like staff who hit a rate limit in Claude Code to come to her first rather than find purchasing options in the session.

Two environment variables hide the relevant commands. `DISABLE_EXTRA_USAGE_COMMAND=1` hides `/usage-credits`, the command that lets users purchase additional usage beyond rate limits. The variable's name says "extra usage", while the command it hides is called `/usage-credits`. The second variable, `DISABLE_UPGRADE_COMMAND=1`, hides `/upgrade`.

```json
{
  "env": {
    "DISABLE_EXTRA_USAGE_COMMAND": "1",
    "DISABLE_UPGRADE_COMMAND": "1"
  }
}
```

Saved in `~/.claude/settings.json` on each machine, the two values apply every time `claude` runs.